When a meeting participant asks for Smart Summary (AI-generated meeting summaries) to be enabled, the request reaches the host or cohost. In a Zoom Meeting SDK for Windows app, the host side identifies the requester with `GetSenderUserID()` and approves with `ContinueApprove()`, as in the Zoom plugin's example from Anthropic's knowledge-work-plugins repository:

```cpp
unsigned int requesterId = handler->GetSenderUserID();
handler->ContinueApprove();
```

Both methods belong to the `IMeetingApproveEnableSmartSummaryHandler*` named `handler`, which the app gets as the argument of `onSmartSummaryEnableRequestReceived`.